**Claude Security flagged something we knowingly live with. Can I close it without pretending it's fixed, and is it worth writing a note nobody will read?**

Dismiss it as an accepted risk. Triage in Claude Security (beta, Claude Enterprise) lets you mark a finding fixed or dismiss it as a false positive, an accepted risk, a duplicate, or for another reason. The note does get read. Picking a reason and adding a triage note builds an audit trail and gives later reviewers context, and Claude also reads notes on dismissed findings and uses them for the Project. In addition, every finding has a History showing who changed it and when, for audit and compliance.